A city council aide is reviewing a flyer that quotes a real crime figure but leaves out the background that gives it meaning. Calling it false would be wrong, and calling it true would feel dishonest. He needs a finer scale than yes or no.

The `/fact-check` command of the research agent in Anthropic's claude-agent-sdk-demos repository uses five verdicts in its verification assessment step, applied to each component of a claim. TRUE means strong evidence supports it. FALSE means strong evidence contradicts it. PARTIALLY TRUE means some aspects are correct and others are not. UNVERIFIABLE means it cannot be confirmed with available sources. MISLEADING means it is technically true but lacks context.

The flyer's figure fits the definition of MISLEADING. A component for which no confirming source turns up has its own label, UNVERIFIABLE, separate from FALSE.